Input, output, queries, logs and dependencies each get one security rule in a sample Claude Code skill published by Anthropic. External input is always validated and data is sanitized before output. Queries are parameterized, sensitive information is never logged, and dependencies are kept updated. These rules sit under "Security Practices" in `skills/code-standards/SKILL.md` of the example `code-quality` plugin, in the plugin-dev plugin of anthropics/claude-plugins-official.